**`items.tools.agent_toolset_20260401.default_config`**

In the `anthropic_beta_agents` data source of the Anthropic Terraform provider, `items.tools.agent_toolset_20260401.default_config` is the default configuration block of the `agent_toolset_20260401` toolset. It exposes `enabled` (Boolean) and `permission_policy` (Attributes), the latter being the permission policy for tool execution. Both attributes are read-only. The provider is beta pre-release software, so breaking changes may require configuration updates.

```
items.tools.agent_toolset_20260401.default_config
  enabled            (Boolean, read-only)
  permission_policy  (Attributes, read-only)
```